Leftover wording such as "answer immediately and do not think" has a side effect on Claude Sonnet 5.5 when up-front thinking is already disabled through the Claude API: the visible reply becomes more likely to contain internal XML tags. Search your prompts for every instruction of that kind and remove it. The advice applies to requests that use the model's lowest thinking setting, `thinking: {"type": "between_tools"}`.